# How to Take a Local MCP Server from Tool Definition to Running Process

These steps follow the Node/TypeScript guide in the mcp-builder skill of Anthropic's anthropics/skills repository, which covers v1 of the MCP TypeScript SDK (`@modelcontextprotocol/sdk`) and should be used only for projects already on v1.

1. **Pick the tools.** The implementation quality checklist calls for a focused implementation, with the most important and valuable tools built.

2. **Validate input.** Every tool checks its input at runtime with a Zod schema that enforces `.strict()` and has proper constraints and descriptive error messages.

3. **Register each tool with `registerTool`.** Include `title`, `description`, `inputSchema` and `annotations`. The description states explicit input and output types, gives return value examples and documents the schema completely. All four annotations must be set correctly for the tool; the guide's user-search tool uses these values:

```typescript
annotations: {
  readOnlyHint: true,
  destructiveHint: false,
  idempotentHint: true,
  openWorldHint: true
}
```

4. **Remove duplication.** Never copy-paste similar code between tools. Logic being written a second time goes into a function, pagination, filtering, field selection and formatting are shared, and authentication/authorization logic is centralized.

5. **Connect over stdio**, the transport for local integrations:

```typescript
import { StdioServerTransport } from "@modelcontextprotocol/sdk/server/stdio.js";

const transport = new StdioServerTransport();
await server.connect(transport);
```

6. **Build, then run.** The TypeScript code is always built before it runs:

```bash
npm run build
npm start
```

For development with auto-reload, use `npm run dev`. The guide does not count the implementation as complete until `npm run build` finishes successfully.